Every `GET` request and every validation request that a Claude Enterprise organization sends to the Plugins API draws on one shared budget of 300 requests per minute. The budget belongs to the organization in which the key was created; a key with no organization of its own counts against the parent organization. Retrieving a Plugin by ID through Get Plugin, `GET /v1/organizations/plugins/{plugin_id}`, falls under this rate limit. Organizations with HIPAA readiness enabled cannot call the API.